# Saving device files to SharePoint and OneDrive from Claude Desktop

The local Microsoft 365 connector gives Claude two tools for writing files: `sharepoint_upload_file` and `sharepoint_update_file`. Starting with Claude Desktop 19.9903.0, Claude can hand either tool the path of a file on the device, and Claude Desktop sends the file's content to SharePoint or OneDrive. The file can be up to 7 MB. Claude may name any file in the session's folders, and in a task it may also name a file that the user attached.

Saving by path is unavailable in two settings: a HIPAA-ready organization on the Enterprise Admin Console, and Code sessions on an SSH host. A Code session in WSL can send files this way only with Claude Desktop 20.24353.0 or later.

Claude Desktop screens the path first. It refuses a file whose name marks it as a credential file, `.env` being one example, and a file that a `Read` deny rule covers. This screening applies to saving by path alone. Content that Claude has already read can still be placed directly into the call.

The destination is checked as well. The connector won't overwrite a Word, Excel, PowerPoint, PDF, or MP4 file that Microsoft reports as carrying a sensitivity label, since new content could remove the label. This refusal holds whether or not an administrator has configured a list of labels to block.

Whether the user sees a prompt depends on `toolPolicy`, the part of the connector's entry that sets each tool to `allow`, `ask`, or `blocked`. When one of the two tools is set to `"allow"`, Claude saves the file in the Claude tab with no question to the user. Because Claude passes only a path, a shared file can end up replaced by content that Claude never read.